Description, part of the 4D framework referenced in Claude Academy's AI Capabilities and Limitations course, acts on Working Memory. Working Memory is the property that an AI model has a fixed context window, a workspace holding everything it can attend to. Knowing how that window works tells a user three things: how to structure context, when to front-load (put important material first), and when to start fresh.